Reference material and media are two input checks in a code-based cost profile of a Claude API application. The reference material check asks whether documentation or a manual is inlined into every request. The media check asks whether images, PDFs or large files enter the context at full size. Both are answered by reading the code that builds requests, and both look for bulk on the input side.